A reviewer looking for the letter that notifies a provider of a prior authorization outcome will find it at `outputs/notification_letter.txt`, while the final decision record sits in a different folder at `waypoints/decision.json`. Both files are written by Subskill 2, named Decision & Notification, of the Prior Authorization Review Skill, a Claude Code skill that Anthropic includes in its experimental Claude for Healthcare plugin.